**Q: We're nearly ready to submit our Zoom app. One feature in our Marketplace description isn't finished, but I figure we can ship it after approval. That's fine, isn't it?**

It puts the submission at risk. The Zoom plugin's Marketplace Publishing & ISV Guide (the plugin is partner-built, in Anthropic's knowledge-work-plugins GitHub repository) says all advertised features must work, and it lists non-functional features as a common reason for rejection. Two other requirements in the guide are stated just as firmly. The app must handle the `app_deauthorized` webhook event, which the guide uses to clean up when a customer uninstalls the app, and the privacy policy must cover Zoom data usage. Falling short on either one is also a common rejection reason.